Handling nothing but files doesn't exempt an AI security server from answering prompts in Inference hooks for Claude Enterprise, where file checks are in beta. Two mechanisms send no file frame, only a prompt: **Test connection**, and the recovery checks that follow a circuit breaker trip. When a files-only server leaves the recovery prompt unanswered, the circuit breaker remains tripped, and it takes turning **Enforce verdicts** back on to clear it.